An organizer of online trivia nights wants her web app to post a greeting that every player in the call can read, without her typing it into the meeting window. Her developer has embedded the call with the Zoom Meeting SDK Web Client View, the full-page Zoom interface that is scripted through the `ZoomMtg` global singleton.

The method for this is `ZoomMtg.sendChat`. It takes an object with a `message` and a `userId`, and the Client View skill in the Zoom plugin for Claude notes that a `userId` of `0` means everyone.

```javascript
ZoomMtg.sendChat({
  message: 'Hello!',
  userId: 0  // 0 = everyone
});
```

Because the greeting is meant for the whole room, the developer sets `userId` to `0` and replaces the `message` text with the organizer's welcome line.